**Should I teach Haiku to summarize the problem for the advisor?**

*I'm drafting a prompt telling Claude Haiku 4.5 to write a crisp question as the argument to `advisor()`. How long should that question be?*

Drop that instruction; there is no argument to write. With the Claude API's advisor tool (beta), the executor model calls `advisor()` with no parameters, and the stronger advisor model receives the executor's history. Anthropic's alternative system prompt for Haiku coding workloads opens by saying so:

```text
Consult a stronger reviewer who sees your full conversation transcript.

No parameters. When you call advisor(), your entire history (task, every tool call and result) is automatically forwarded. The advisor sees exactly what you've done.
```

The task, each tool call and each result travel automatically. That block is intended for Haiku executors running predominantly coding or write tasks.